**Q: Our company is on a Team plan. A friend on Pro can get Claude to drop files into a connected app, but it isn't working for anyone in our office. What's different for us?**

The plan is the first thing to check. On Team and Enterprise plans, Claude's connector file transfers stay off until an owner turns them on. Your friend's Pro plan is one of the plans where they are on, along with Max and Ultra. An owner on your Team plan has to enable the feature before you can ask Claude to send files to a connected app or save files from it. After that, the usual condition holds: transfers work with directory connectors whose developers have added file support.